**Q: How do I get self-hosted Claude Managed Agents? I assumed I'd just switch it on myself.**

You need to ask for it. Requests for access to self-hosted Claude Managed Agents, the setup where you operate the server, its database, and the sandboxes yourself, go through your Anthropic account team, so contact them to get started. It's worth checking first whether a Claude Console organization that you belong to has been given access already. In that case, sign in to the Claude Console at https://platform.claude.com and switch to that organization.